# Glossary: five values that Sign in with Claude asks you to compare

An app that lets people sign in with Claude (a Beta Service, so endpoints, parameters and behavior can change) handles several values with short names. Some arrive on the callback, which is the browser redirect back to your app. Others arrive as claims in the ID token, a JSON Web Token (JWT) that Anthropic signs.

**`state`.** A random value that your back end creates when the sign-in starts. Compare the callback's copy with the one held in this browser's own session. Using the callback's `state` as a lookup key lets a forwarded link sign your user in as someone else.

**`iss`.** The issuer, `https://identity.anthropic.com/users`. It differs from the host that sends the redirect, `auth.claude.com`. You check it twice: as the URL-decoded callback parameter, which must match exactly, and as a claim in the ID token. If the callback's `state` or `iss` is absent or wrong, stop and redirect to an error page, which keeps the code from staying in the address bar.

**`aud`.** The token's audience, which must be your app's client ID. Many JWT libraries check `aud` and `iss` only when you pass the expected values.

**`nonce`.** A second random value stored at the start of the sign-in. Your own code compares it with the token's claim. A token whose signature verifies is still rejected unless `nonce`, `aud` and `iss` match and `exp` is in the future.

**`sub`.** The user's identifier. It stays the same every time one person signs in to one OAuth app, and each app gets a different one. Your test app and your production app therefore see two `sub` values for the same person.